Two developers on a fantasy football newsletter disagree about Claude's weekly match recaps. One thinks that the newest prompt is punchier, the other prefers last month's version, and each points to a favorite sample. Nobody has written down what a good recap is.

Anthropic's prompt engineering guide for Claude expects this groundwork to be finished before a prompt is improved. The team needs a clear definition of the success criteria for the use case, and it needs some ways to test empirically against those criteria. Here that could mean agreeing that a recap names the top scorer and gets the final score right, then checking both prompts on a set of past matches. Anthropic's page "Define success criteria and build evaluations" gives tips and guidance for both steps. The guide also assumes a first draft prompt, which this team already has.